The `search_result` content block lets an application give Claude its own text to cite, and the Claude Messages API does not force a choice about how that block arrives. A conversation may hold pre-fetched blocks placed in a user message and further blocks returned by a custom tool inside a `tool_result`. With citations enabled on all of them, a single reply from `claude-opus-5-6` can carry one citation that points to the pre-fetched block and another that points to the tool-returned block. Managed Agents is narrower: it accepts `search_result` blocks only in tool results.